**Using more than one Skill in a single Claude API call**

A single request to Claude is not limited to one packaged procedure. A developer who has uploaded several Skills, each a folder built around a `SKILL.md` file, can layer them onto the same `messages.create` call by adding one entry per Skill, each with a `skill_id` and a `version`. The code execution tool is required on that call. Layering works because the attachment point, the `skills` array inside `container` (written `container.skills`), takes a list.